# Design note: traffic that a Claude for M365 bootstrap endpoint must handle

**Context.** We deploy the Claude Office add-ins through a third-party platform and serve admin-provisioned skills from a bootstrap endpoint's `skills` array. Each open pane of the add-in calls the endpoint on its own.

**Sources of calls.** A pane reads the array when it loads and at each scheduled bootstrap call before the response expires. User actions add further calls: selecting New chat; starting a chat's first message by typing or choosing a suggested prompt; and opening a list of skills, either with `/` at the start of a word in the chat input or with the + button and then Skills.

**Rate.** New chat and first messages cause at most one extra call every 30 seconds per pane, measured from the pane's last read of the skills. Opening a skills list has no such interval. It always calls, unless an earlier call is unanswered or skills are still loading, and a `/` typed during Claude's reply calls once the reply ends. A pane keeps one of these calls open at a time and drops it after 10 seconds of silence. No other limit caps calls per minute, so we size for users who open skill lists often.

**Retries.** An unreachable endpoint or a 5xx, 408, 425 or 429 status leads to as many as three retries, so returning 429 doesn't simply end the traffic. Downloads of skill files get no retries.

**Tokens.** From these user-triggered calls the add-in takes only `skills`, ignoring any token or other setting. We must not revoke an earlier token on issuing a new one; earlier tokens stay valid until they expire.

**Per-app lists.** Every bootstrap call has an `X-Claude-User-Agent` header beginning with `claude-word`, `claude-excel`, `claude-powerpoint` or `claude-outlook`. We match that prefix and return only that app's skills.